Trimming or reformatting stored strings is common in PHP code that saves a conversation between turns, and one value in a Claude response must be exempt. When thinking blocks, which contain Claude's reasoning, go back to the Claude API on a later turn, an opaque string attached to each block has to be unchanged. The Anthropic PHP SDK exposes it as `$block->signature` on `ThinkingBlock`.

```php
if ($block instanceof \Anthropic\Messages\ThinkingBlock) {
    $saved[] = $block->signature; // stored unmodified
}
```